`$.ui.log` is the call a Claude Code mod uses to write its own log lines, and its second argument decides where they go. Passing `{ to: 'debug' }` sends the message to the debug log:

```js
$.ui.log('message', { to: 'debug' })
```

Called without that second argument, `$.ui.log` puts the message in the transcript as a dim line instead.